# The life of a `MessageStream`

In the Anthropic TypeScript SDK, `anthropic.messages.stream()` returns a `MessageStream`, which reports the progress of a streamed reply as named events. You subscribe with `.on(name, handler)`. The same object has an async iterator and helper methods that accumulate events for you.

**Opening.** `connect` is the first event. It fires when the connection with the Anthropic API is established.

**Incremental output.** `streamEvent` fires when a stream event is received from the API, and it is not fired when the object is not streaming. Its handler has the signature `(event: MessageStreamEvent, snapshot: Message)`. A snapshot is the accumulated value so far, here a `Message` built up progressively over events. Two narrower events follow the same pattern for deltas, which are incremental pieces of output:

- `text` passes `(textDelta: string, textSnapshot: string)` when the API sends a text delta.
- `inputJson` passes `(partialJson: string, jsonSnapshot: unknown)` when the API sends a JSON delta.

**Completion of parts.** `contentBlock` delivers a `ContentBlock` that is done streaming and corresponds to the `content_block_stop` server-sent event (SSE). `message` delivers a finished `Message` and corresponds to the `message_stop` SSE event. `finalMessage` is currently equivalent to `message`, but it fires after it.

**Interruptions.** An error encountered while streaming fires `error` with an `AnthropicError`. A signal to abort fires `abort` with an `APIUserAbortError`.

**Closing.** `end` is the last event fired in the stream.

```ts
const stream = anthropic.messages.stream({
  model: 'claude-sonnet-5-6',
  max_tokens: 1024,
  messages: [{ role: 'user', content: 'Explain prime numbers.' }],
});

stream.on('connect', () => console.log('connected'));
stream.on('text', (textDelta) => console.log(textDelta));
stream.on('end', () => console.log('finished'));
```